**Quick check on Zoom Virtual Agent for iOS: message handlers are needed for exit, common and handoff flows, correct?**

Correct. The integration model in the `virtual-agent/ios` skill, part of the partner-built Zoom plugin in Anthropic's knowledge-work-plugins repository, has the app register message handlers for exactly those three flows: exit, common and handoff.

These handlers are one piece of an integration built on `WKWebView`, the web view in which the app loads the Virtual Agent campaign URL. The skill's description lists message handlers and the `support_handoff` relay among the things it is meant for. Register the handlers before web interaction, which the skill treats as a hard guardrail. For worked bridge patterns, the skill links to `examples/js-bridge-patterns.md`.